Salesforce and HubSpot are listed as options for the Enterprise Search plugin in the anthropics/knowledge-work-plugins repository, but neither comes as an included server. They belong to the one category out of the plugin's seven that has no pre-configured server. That category is CRM, which plugin files refer to with the placeholder `~~CRM`.